**Q: Does a bigger speedup from `low` effort on Claude Opus 5.5 always come with a bigger accuracy drop?**

Not in Anthropic's measurements, which compared `low` with `medium` effort for the typical task:

| Benchmark | Time saved | Score lost |
| --- | --- | --- |
| HLE | 30% | 3.4 points |
| Internal physics problems | 47% | 14.0 points |
| DRACO | 84% | 13.3 points |

DRACO saved far more time than the physics set yet lost slightly fewer points. HLE had both the smallest speedup and the smallest loss. Every case traded some score for speed. The results come from 3 attempts per task on HLE and DRACO and 4 on the physics problems.